**Q: Management outlook on the S&P Global equity research tear sheet: where does it go?**

A: First. If management issued forward guidance, the equity research template of the S&P Global plugin's tear-sheet skill makes it the opening bullet of Recent Earnings Highlights, with a bold "Guidance:" prefix. The skill's own example reads: "**Guidance:** FY2026 EPS of $19.40–$19.65, implying 9–10% growth; organic revenue growth of 6–8%." Its stated reason is that guidance is the single most actionable forward-looking data point for an analyst and should not be buried among operating highlights. The rule applies only when management actually provided guidance.